**Briefing: the PropertyMe plugin for Claude**

PropertyMe is a plugin listed in the Claude marketplace, at claude.com/marketplace/plugins/propertyme. Its name refers both to the plugin and to the product that the plugin links to Claude. The marketplace entry carries the label "Anthropic verified".

**Purpose.** The listing states the plugin's purpose in one sentence: "Connect PropertyMe to Claude to access deeper insights and get more from your portfolios." The sentence names an action, which is connecting PropertyMe to Claude, and two results that the listing claims for it. One result is access to deeper insights, and the other is that users get more from their portfolios. Both benefits are the listing's own description of the plugin.

**Connected data.** The listing uses the term "connected data" for the PropertyMe information that the plugin links to Claude. It names five kinds:

- properties
- jobs
- tasks
- inspections
- contacts

The list closes with the words "and more", so these five are named examples of the connected data, and the listing indicates that further kinds are included.